Whether a Claude API request needs the Linked billing beta header depends on one thing: the presence of `billing_policy`. Requests without that field can go without the header, while requests that send the field must have it. Linked billing, currently in beta, lets you choose per request whether your organization or a linked customer's organization pays. The header value to use is `user-profiles-billing-2026-10-01`.